Filtering by language pair is the feature a subtitle-translation team wants on its eval page, so the browser needs all the cases as JSON. Subtitle lines often contain tags like `<i>`, and any case could contain `</script>`.

Claude's eval and hillclimb workflow sets two rules for a custom page that embeds data as JSON in a `<script>` block. The build script writes every `<` as `\u003c`. The page displays values with `textContent` and never with `innerHTML`.

```js
// in the build script
const json = JSON.stringify(cases).replace(/</g, "\\u003c");

// in the page
cell.textContent = value;
```

Both steps follow from treating case text and model output as data rather than markup. The encoding protects the script block that carries the data, and `textContent` shows a line such as `<i>Bonjour</i>` as literal characters.